"Agents and workflows", a part of the Claude Academy course "Building with the Claude API", teaches architecture patterns for autonomous AI systems. It covers parallel execution (also called parallelization), operation chaining, conditional routing and effective debugging strategies. Across the course, learners design two kinds of system with Claude: deterministic workflows and flexible agent systems.